**Q: I haven't used Chart.js before. In the build-dashboard skill, where does a chart sit in the page, and how does the JavaScript find it?**

The build-dashboard skill in the data plugin of Anthropic's knowledge-work-plugins repository uses Chart.js, a JavaScript charting library, with a standard container pattern. A `div` with the class `chart-container` holds an `h3` with the class `chart-title` and a `<canvas>` element that has an id:

```html
<div class="chart-container">
    <h3 class="chart-title">Monthly Revenue Trend</h3>
    <canvas id="revenue-chart"></canvas>
</div>
```

The skill's chart functions, such as `createLineChart` and `createBarChart`, take that id as their `canvasId` argument and get the drawing context from it:

```javascript
const ctx = document.getElementById(canvasId).getContext('2d');
```

Each function then returns `new Chart(ctx, {...})`, with the chart's type, data and options inside the object.